A proxy that blocks `api.anthropic.com` can keep Claude Code from learning that the Claude Enterprise HIPAA configuration is on, because the organization policy comes from that host. The symptom is that `HIPAA` is absent from `/status`. Letting the host through the proxy and then restarting Claude Code is the fix. To diagnose the problem first, run `claude doctor` from a terminal or enter `/status` inside a session. In either output, read the `Organization policy` line, which in `claude doctor` reports where the policy came from or why it failed to load.